The MCP Server Evaluation Guide in the mcp-builder skill of Anthropic's anthropics/skills repository has a stability rule: evaluation questions must be designed so that the answer does not change. Authors are told not to ask questions that rely on "current state", which is dynamic. The guide gives three examples of things not to count: the number of reactions to a post, the number of replies to a thread, and the number of members in a channel.